# Troubleshooting questions for the browser toolset in the beta Messages API

These questions concern the `browser` toolset in the Claude platform's beta Messages API.

**`read_console` returned nothing. Was the tab silent?**
Not necessarily. The action returns log entries, errors and warnings, one line per entry, and it covers only what accumulated since the driver attached to the tab and since the last read. For a tab that predates attach, an empty result does not mean that there was no traffic.

**Why would "ref_7" stop working as a `scroll_to` target?**
The input type `BetaBrowserScrollToInput` takes a `target` with `type: "ref"` and a `ref` string that a prior `read_page` or `find` result returned. Navigation or a major re-render makes such a reference stale. A reference is also scoped to the tab that produced it, so check which tab it came from.

**Which tab does an action without `tab_id` act on?**
It acts on the active tab. The `switch_tab` action sets that tab: it takes a required `tab_id` string, and the named tab becomes the one to which actions lacking a `tab_id` apply.

**Is `scroll_amount` in the `scroll` action a pixel count?**
No, the unit is scroll-wheel notches. The field is optional, its minimum is 1, its maximum is 10, and its default is 3. A value such as 500 falls outside the allowed range.